Reusing a long shared prompt across many Claude Sonnet 5.5 calls involves paying a premium to store it and a small rate to read it back. Per million tokens, a write with a 1-hour lifetime is $4 and one with a 5-minute lifetime is $2.50, compared with $2 for ordinary input. Each later read is $0.10 per million tokens on this model. A prompt shorter than 512 tokens falls under the model's minimum and cannot be cached. The feature is called prompt caching.